**Keeping Claude Code from storing Amazon Bedrock model refusals**

At launch, Claude Code checks whether your Amazon Bedrock account can use the models it intends to run. If the account can't invoke one of them, that refusal may be stored locally for as long as a day. Anyone who doesn't want these results carried from one start to the next can switch the memory off with one environment variable: set `CLAUDE_CODE_SKIP_MODEL_ACCESS_MEMORY=1`, and Claude Code no longer remembers refusals.